**Adding up subagent tokens and cost in Claude Code**

To roll up tokens and cost across subagents, filter Claude Code's token and cost counters to `query_source` `"subagent"`. Summing numbers from a PostToolUse hook on the `Agent` tool does not produce that rollup, because the token figures in its `tool_response` come from each subagent's last API request rather than the whole run. The combined count of input, output, and cache tokens for that one request is `totalTokens`. The per-type breakdown, with `input_tokens`, `output_tokens`, `cache_creation_input_tokens`, and `cache_read_input_tokens`, is the `usage` object.